A subagent described as `Agent from my-plugin plugin`, and named after its file, points to frontmatter that Claude Code couldn't parse in a plugin called `my-plugin`. A parse failure doesn't necessarily stop a plugin agent from loading. It can load with all of its fields ignored, so settings such as `name`, `description`, and `model` take no effect. To locate the agent files with this problem, run `claude plugin validate` in the shell.